**Q: My understanding is that the Eulerian integration for Claude only does multi-touch attribution, with nothing on marketing mix or incrementality. Correct?**

A: No, its attribution coverage is wider than that. According to its Claude marketplace listing, the Eulerian Marketing Platform MCP, which connects Claude to a Eulerian Technologies account, does give access to multi-touch attribution models. It also gives access to marketing mix modeling (MMM) with saturation curves, incrementality testing, view-augmented attribution and full customer journey analysis. The Attribution area includes management work too: Claude can manage media categories and real-time attribution model configurations. Both of the methods you expected to be missing, MMM and incrementality testing, are named explicitly in the listing.